A web developer for a tutoring business wants video sessions to appear on the company's own site. She installed a Zoom library, opened her page in a regular browser, and has spent an afternoon chasing functions that seem to be missing.

The SDK selection guardrail in the Zoom Apps SDK preflight runbook, from the partner-built Zoom plugin in the anthropics/knowledge-work-plugins repository, separates two SDKs. The Zoom Apps SDK is for apps that run inside Zoom client contexts. The Meeting SDK is for embedding Zoom meeting UI into one's own website or app. The runbook adds that anyone debugging "missing Zoom Apps APIs" in a standalone browser page is likely in the wrong SDK or runtime.

Since her goal is a Zoom meeting embedded in the tutoring site, the Meeting SDK is the one to use. The Zoom Apps SDK would fit if she were building something that opens inside the Zoom client.